A volunteer coordinator at a food bank, Declan, is puzzled. He tried to ask a helper to join the charity's organization on Anthropic's Claude API, and the response was HTTP status 400 with the code `email_domain_not_allowed`. The address was spelled correctly.

In the organization Invites resource, this error means that the organization restricts invites to an allowed list of email domains, and one of two things is true. Either the list is empty, or it does not include the domain of the email address.

```
error_code: "email_domain_not_allowed"
details: EmailDomainNotAllowedErrorDetails
  error_code: "email_domain_not_allowed"
```

Both causes produce the same code, so Declan has two possibilities to consider. If the list has entries, the helper's domain is missing from them. If the restriction is in place and the list is empty, no domain is on it, and the cause is not particular to this helper's address.